**Six package managers, cached between agent runs**

Six package managers are available for giving a Claude Managed Agents run its dependencies: apt, cargo, gem, go, npm and pip. What they install is cached across sessions, where a session is one run of an agent. Two rules apply to the object that holds this package list. No two of them in the same workspace may share a name, and one cannot be deleted while any session still references it. That object is the Claude Managed Agents environment.